**Q: We're quoting a new revision but only have the Rev 1 routing. I figure quote-build will at least use it as a lower-confidence number, right?**

No. In the Claude for Manufacturing `quote-build` skill, a routing for another revision of the part is superseded and is never priced from at any rung of the hours ladder. It appears on the internal sheet with a note such as "Rev 1 routing — superseded, not used". Rung 1, the top of the ladder, requires a routing for the part and for the revision being quoted, cited by file and row or record. A routing that records no revision at all is handled differently: it is usable, but it carries the label "routing revision not recorded — confirm it is current for Rev X".